**Q: I'm new to this. I was trying the claude-quickstarts demo that runs Claude Managed Agents sessions inside NVIDIA OpenShell sandboxes, and `on-work.sh` exited with an error because OpenShell rejected my policy. Now when I send the session another message I get a 400. How do I wake it back up?**

You don't revive that session; you replace it. In this demo, `on-work.sh` is the host script that creates or restarts a session's sandbox and starts the worker inside it. Once it exits non-zero, the session is left waiting on its tool call, and it rejects any new `user.message` event with a 400 error.

Fix whatever made the script fail, which in your case is the policy, and then create a new session.